`fields.json` is the file at the center of Step 2 in FORMS.md, part of the PDF skill in the research-agent demo of the anthropics/claude-agent-sdk-demos repository. Step 2 applies to PDF forms that have no fillable fields and is marked REQUIRED. The file describes each form field along with its bounding boxes, the rectangles that mark where a label sits and where data should be entered. Once `fields.json` is written, the same step continues by creating validation images from it, one for each page, so that the boxes can be checked against the form.